The `/written-consent` skill, part of the corporate-legal plugin in Anthropic's claude-for-legal repository, does not stop at state law when it has Claude confirm the rules for acting by written consent. Claude is also to check whether the company's charter or bylaws override any default rule of the state of incorporation. The skill gives three examples of such overrides: a higher signature threshold, a different notice window, and a restriction on which actions can be taken by consent.